**Q: Claude Code blocks force-pushes during a `/ship` watch. Does that cover a test script in my branch that calls git?**

It doesn't. The block applies to Claude's direct `gh` and `git` commands when Claude acts without a message from you. During a watch (Claude's ongoing work on a pull request after `/ship` or `/steward`), Claude also runs programs from your branch, such as your tests. Claude Code checks only the command that starts such a program, under the session's permission mode.

What the program does once it's running falls outside that check, so it can merge or force-push with your credentials. Before you leave a watch alone, consider what the tests and scripts on your branch do and who can change them.